**Is there a way to know how big my prompt is before I actually send it to Claude? I keep finding out after the fact.**

Yes. Claude Platform has a feature called token counting, which tells you how many tokens a message contains before it goes to Claude. You call the `messages/count_tokens` method of the Claude API with the message you intend to send and get the number back.

Knowing the count in advance serves three main purposes. You can manage rate limits and costs proactively instead of reacting later. You can make model routing decisions, choosing which Claude model handles a request. And you can trim or expand a prompt so that it fits a target length.